**I was told SSO is mandatory before we can use the Enterprise Admin Console for Claude Desktop. We haven't connected our identity provider yet. Are we blocked?**

You aren't blocked. Single sign-on is recommended for the Enterprise Admin Console, but it is optional. Without it, the users whom you invite sign in with their work email address. If you do plan to use single sign-on, the order matters: set it up before you invite users to the Claude Enterprise organization that Anthropic created for your deployment. So decide first whether you will connect your identity provider, complete that connection if so, and only then start adding people.